**Keeping developer credentials away from sandboxed commands on Windows**

Cached feed sign-ins in `%LOCALAPPDATA%\MicrosoftCredentialProvider` and `%LOCALAPPDATA%\.IdentityService` are denied to the sandbox group when Anthropic Sandbox Runtime (srt) opens a Windows user profile for reading (alpha support). Individual credential files get the same deny. For git these are `.git-credentials` and `.config\git\credentials`; for cargo, `.cargo\credentials` and `.cargo\credentials.toml`; for Gradle, `keys.properties` under `.gradle\enterprise` and `.gradle\develocity`. The rest are `.netrc`, `_netrc`, `.pypirc`, `.vault-token` and `.terraformrc`. In srt's terms, each one is a protected path of the profile read grant.